**As the engineer, I figured I'd test our Claude Enterprise MCP tunnel purely from the Docker Compose host's shell. Is that how it's done?**

The shell is only where you read the result. The test itself happens in claude.ai, and a member of your organization performs it:

1. The member finds the tunnel's connector (the custom connector that an Owner added for your MCP server) in their connector settings.
2. They click **Connect** to sign in.
3. They ask Claude to use one of that connector's tools.

Your part comes next. Within 2 minutes of the call, check the log of `mcp-proxy`, the tunnel stack's proxy:

```bash
docker compose logs --since 2m mcp-proxy | grep "request completed"
```